Resilience is the requirement in the Anthropic Cyber Defender Program Requirements behind the summary item "Fallback if model access is suspended," and it applies to a Constrained Offering at the Specialized Access tier. The Customer, an organization approved through the Cyber Verification Program, must design and operate the offering so that its availability to Approved End Customers does not depend on uninterrupted access to a Program Model. That includes failing over to a Claude model that is not a Program Model. Version 1.0, effective November 16, 2026, sets this rule.